Each time a notification arrives about its hourly tide-table agent, a sailing app's server downloads the job's entire history and searches for the newest entry. The history keeps growing, and the developer wants to fetch just the attempt in question.

With scheduled deployments in Claude Managed Agents (beta, header `managed-agents-2026-04-01`), each trigger attempt is a deployment run with its own ID, such as `drun_01abc124`. A `deployment_run` webhook event carries that ID in `data.id`, and the Claude API returns a single run from this endpoint:

```
GET /v1/deployment_runs/{deployment_run_id}
```

The handler reads `data.id` from the event and substitutes it into the path:

```
GET /v1/deployment_runs/drun_01abc124
```

The run that comes back shows the outcome. It contains a `session_id` when a session was created, or an `error` with a `type` and `message` when session creation was rejected. Listing remains useful for history reports, while the webhook handler needs only this lookup.